**We only want to send user profile IDs from our cloud account. Should the link come from our main Anthropic org?**

Link from whichever organization creates your user profiles, whether or not you think of it as the main one. In Anthropic's Verification Portal, your reason for linking determines the organization. To send user profile IDs, it's the organization that creates the profiles. For a program, it's the organization that has the program or is applying for it.

Should both reasons apply, with the program in one organization and the profiles in another, ask your account team which to use. You can't move the account between organizations yourself later. After linking to send user profile IDs, tell your account team which accounts or projects you linked.